**CLAUDE.md and the auto mode classifier**

CLAUDE.md content that loads at launch is read by the classifier that screens tool calls in Claude Code's auto mode. Files that load on demand are treated differently: a CLAUDE.md in a subdirectory of your working directory, or a path-scoped rule, isn't added to that content when it loads. An instruction such as "never force push" placed in the project-root CLAUDE.md steers both Claude and the classifier.